**Q: Finance asked why cache-write charges appear twice for some prompts in our Claude batch pipeline. They're the ones that got refused and rerun on another model. Shouldn't a credit have covered that?**

No credit exists for this case. Fallback credit doesn't apply to refusals in Claude Message Batches: a batch result that is `succeeded` with the stop reason `refusal` comes with no credit token. With no token to present, the retry on the second model pays to write any cache again.

A second cache write for those prompts is therefore the expected behavior and not a billing fault. When you budget for a pipeline that resubmits refused batch requests, count the cache write on the retry as a real cost for every cached prompt that gets resent.